**Q: What order would you follow to get Claude itself to handle my upgrade to Opus 5.6, prompts included?**

A: Give Claude `/claude-api` commands. A cautious sequence starts with a report that leaves your code unchanged:

```text
/claude-api list what breaks moving to claude-opus-5-6. Don't edit code.
```

After reviewing the list, run the migration:

```text
/claude-api migrate this project to claude-opus-5-6
```

Then handle the prompts, limiting changes to what you approve:

```text
/claude-api update this project's prompts for claude-opus-5-6. Only fix behavior that I confirm.
```

If you would like to try Claude Opus 5.6 on something new first, the same command can create it: `/claude-api build a small app that uses claude-opus-5-6`.